**Finding which product a local session came from**

Compliance API records of Claude Enterprise sessions on users' machines label their product, with coverage of some products in beta. Cowork in Claude Desktop appears as `cowork`, Claude Code as `claude_code`, Claude Science as `claude_science`, and the built-in chat of Claude in Chrome as `claude_in_chrome`. Claude for Microsoft 365 yields `office_agents/excel`, `office_agents/powerpoint`, `office_agents/word` or `office_agents/outlook`. The Google add-ins yield `office_agents/google_docs`, `office_agents/google_sheets` or `office_agents/google_slides`. Either add-in family gives plain `office_agents` when the app went unrecorded, and an unrecorded product gives `null`. The label is stored in `product_surface`.